Overnight, a furniture retailer's agent rewrites thousands of product descriptions, and some mornings the job is found half finished with no error. The developer wants a notice whenever the job is put on hold.

With Claude Managed Agents (beta), the event to watch is `workflow_run.status_idle`. It arrives on the session's stream when the agent has dynamic workflows turned on, and it means a workflow run went idle because it was paused, for example at the session's budget. It includes `workflow_run_id` (`workflowRunId` in Java), so the notice can name the job.

Idle means paused, and the end of a run has its own event, `workflow_run.status_ended`. The notice also has a blind spot: a pause after an interrupt might not send `workflow_run.status_idle`. If the retailer's code sends `user.interrupt`, which stops the agent and ends no workflow run, it should record that action itself.